**Hi all! My dashboard logs how many tokens each Claude reply used, and I just moved my Node code over to streaming. Could someone show me where the number is now?**

It's on the final message. In the Claude TypeScript SDK, open the stream, iterate over its events, then ask the same stream object for the assembled message:

```typescript
const stream = client.messages.stream({
  model: "claude-opus-5-6",
  max_tokens: 64000,
  messages: [{ role: "user", content: "Hello" }],
});

for await (const event of stream) {
  // Process events...
}

const finalMessage = await stream.finalMessage();
console.log(`Tokens used: ${finalMessage.usage.output_tokens}`);
```

`finalMessage()` resolves to the complete `Anthropic.Message` object, and `usage.output_tokens` on it is the output token count your dashboard wants. There's no need to wrap `.on()` events in a `new Promise()` to wait for the end, since `finalMessage()` deals with completion, error and abort states internally.